Marta has taken over a messaging backend written in Elixir after years of working in other languages. She already uses Claude Code in her daily work, and she wants it to have help from a tool that actually understands Elixir, one that can report problems in the code and follow its structure.

The Elixir LS plugin does this. It appears in the Claude marketplace as `elixir-ls-lsp`, and it integrates the ElixirLS language server with Claude Code. A language server is a program that analyzes code in one language and supplies that analysis to another tool. Through ElixirLS, the plugin provides Claude Code with code intelligence and diagnostics for Elixir projects. Before using it, Marta needs Elixir and Erlang installed, and ElixirLS itself can come from Homebrew, Nix or a build from source.